**A 40 MB upload failed with 400. The cap is 500 MB, right?**

*Claude Files API. The file is small, so I don't see how size could be involved.*

Size can still be the cause, because the Files API has three separate size limits:

| Condition | Status |
| --- | --- |
| One file exceeds 500 MB | 413 |
| Your organization has reached 1 TB of storage | 400 |
| The file is larger than the context window | 400 |

A 40 MB file clears the first limit, so check whether your organization's 1 TB total is used up. The third error concerns using a file. For example, a 500 MB plain text file referenced in a `/v1/messages` request exceeds the context window. Invalid file names also return 400, so read the error message before concluding anything.